# How Java annotations shape a tool's JSON schema

In the Anthropic Java SDK, a tool for Claude can be an ordinary Java class. You register it with `addTool(Class<T>)` on the builder of the beta `MessageCreateParams` class, and the SDK derives a JSON schema from it. Five annotations add to or adjust the result.

Two of them supply prose. `@JsonClassDescription` goes on the class and explains when and how the tool should be used. `@JsonPropertyDescription` goes on one parameter and describes that parameter in detail.

```java
import com.fasterxml.jackson.annotation.JsonClassDescription;
import com.fasterxml.jackson.annotation.JsonPropertyDescription;

@JsonClassDescription("Get the weather in a given location")
static class GetWeather {

    @JsonPropertyDescription("The city and state, e.g. San Francisco, CA")
    public String location;
}
```

A third annotation governs the name. Without it, the tool is named after the simple name of the class, converted to snake case, so the class above becomes `get_weather`. Placing `@JsonTypeName` on the class replaces that default with a name of your choosing.

The last two decide which members of the class count as parameters, and they work in opposite directions. `@JsonIgnore` takes a `public` field or getter method out of the generated schema. `@JsonProperty` brings in a field or getter method that is not `public`.

| Part of the tool | Annotation |
|---|---|
| Description of the whole tool | `@JsonClassDescription` |
| Description of one parameter | `@JsonPropertyDescription` |
| Tool name | `@JsonTypeName` |
| Removal of a `public` member | `@JsonIgnore` |
| Addition of a non-`public` member | `@JsonProperty` |